Before a furniture retailer launches its shopping assistant, the lead developer has to list the contracts that govern how prompts and responses are used. The assistant calls Claude through Microsoft Foundry, so he wrote down only the Microsoft paperwork and assumed the list was complete.

The list is missing Anthropic's side. Anthropic's data use terms apply to calls to Claude through Microsoft Foundry, and Microsoft's terms also apply to the use of Foundry. Anthropic's terms are in two documents: the Commercial Terms of Service (https://www.anthropic.com/legal/commercial-terms) and the Data Processing Addendum (https://www.anthropic.com/legal/data-processing-addendum). He should add both next to Microsoft's terms.

One check comes first. If the retailer negotiated its own agreement with Anthropic and that agreement covers Foundry, he refers to the negotiated agreement instead of those two standard Anthropic documents.